**Checking a vendor's price against existing agreements**

To see how a vendor's pricing stacks up against agreements already in place, and to have present contract terms, past spend and renewal dates fetched rather than typed in, an operations team needs a procurement tool connected. With that connector in place, the data retrieval and the price comparison are handled by `/vendor-review`, a skill from the Operations plugin in Anthropic's anthropics/knowledge-work-plugins repository.